**Comparing `authors.yaml` and `registry.yaml` in Claude Cookbooks**

The `add-registry` command in the Claude Cookbooks repository, an instruction file that tells Claude how to register a new notebook, can edit two YAML files. One holds authors and the other holds notebooks.

An `authors.yaml` entry sits under a key, the author's GitHub username, and has three fields:

```yaml
github-username:
  name: Full Name
  website: https://github.com/github-username
  avatar: https://github.com/github-username.png
```

Here `name` is the full display name, `website` is either a GitHub profile URL or a personal website, and `avatar` defaults to `https://github.com/<username>.png`.

A `registry.yaml` entry is a list item with six required fields:

```yaml
- title: Example Notebook Title
  description: Brief description of what this notebook covers and teaches users.
  path: category/notebook_name.ipynb
  authors:
  - github-username
  date: 'YYYY-MM-DD'
  categories:
  - Category Name
```

Its `path` is written relative to the repository root. Its `date` is today's date, the day the command runs, in YYYY-MM-DD format, and the template wraps that value in quotes.

The GitHub username links the two files: it is the key in `authors.yaml` and the value listed under `authors` in `registry.yaml`. They differ in when they change. The purpose of the command is to add a `registry.yaml` entry, whereas `authors.yaml` gains an entry only for a new author. Claude is told to ask the user for the author's GitHub username and look for it among the keys of `authors.yaml`. When the username is missing, Claude asks the user for the author's details and adds them to that file.